The run-summary block is the fixed opening of every routine, unattended handoff run in the claude-tag-oncall plugin for @Claude Tag in Slack. A handoff is the report produced at rotation change. The block lists the window, counts, open items and needs-a-human, and the run also attaches at least one chart. The aim is that someone reading only that message has the whole picture.